A site reliability engineer is tracing a weekend spike in Claude spend and wants minute-by-minute figures from Friday evening to Monday morning. The Claude API's Get Cost By Dimension endpoint gives minute buckets with `time_bucket_width="1m"`, but such a request may span at most 24 hours. The limit falls to 6 hours when `group_by[]` includes `claude_project_id` (the claude.ai Project) or a tag. She therefore splits the weekend into several requests, each with the required `ending_at`.

```http
GET /v1/organizations/analytics/cost?starting_at=2026-09-12T00:00:00Z&ending_at=2026-09-12T06:00:00Z&time_bucket_width=1m&group_by[]=claude_project_id
anthropic-beta: analytics-usage-cost-2026-08-24
```

These calls go to a beta endpoint that needs an API key with the `read:analytics` scope or an Admin API key. It is not available to organizations with HIPAA readiness enabled, whose requests return a 400 error.